To get a container image into ECR for the agent, you need the registry address, a login and an ARM64 build. In the archived Long-Horizon Coding Agent Demo (anthropics/riv2025-long-horizon-coding-agent-demo), `make show-config` supplies the ECR URI, and the output of `aws ecr get-login-password --region us-east-1` is piped into `docker login`. The build and upload then use that URI:

```bash
docker build --platform linux/arm64 -t <ECR_URI>:latest .
docker push <ECR_URI>:latest
```